Stuck at an airport, Elena opens her laptop on the public Wi-Fi to add a new office to the addresses her Claude Console organization accepts. The same command and key worked at her desk yesterday, but now the answer is `403`.

She is calling the Claude API's Replace IP Allowlist endpoint, `POST /v1/organizations/ip_allowlist`, which overwrites the organization's list of address ranges. While that list is enforced and holds a range, a request from an address outside it returns `403`. The airport network is not on her organization's enforced list, so the edit is refused. Elena needs to send the request from an address the list covers, and the new list must include that address too.

The IP Allowlist API is in beta, and every request must include `anthropic-beta: admin-ip-allowlist-2026-10-22`.